An error thrown in the Java, C# or PHP SDK while inspecting a session on a self-hosted Claude Managed Agents server can come from reading a field which that server omits. The field is `async_tools`. Apart from that server, session responses carry it, and it shows whether the session has async tools, meaning the agent continues while calls are open. A handler that receives sessions made by other code should look at it instead of assuming either mode.